The get-group request, `GET /v1/organizations/rbac_groups/{rbac_group_id}`, fetches one Claude Enterprise group by its `rbac_group_`-prefixed ID and calls for the `read:rbac_groups` scope. Its result includes `source_type`. A value of `direct` marks a group the Admin API can modify, and `scim` marks a group provisioned by the identity provider that the API can only read. The Anthropic Python SDK equivalent is `retrieve`:

```python
client = anthropic.Anthropic()

group = client.beta.organization.rbac_groups.retrieve(
    "rbac_group_01UvWxYzAbCdEfGhIjKlMn"
)
print(f"source_type: {group.source_type}")
```